**Troubleshooting Claude Science: viewers and PDFs**

**An attached file opens as plain text.**
Normally, selecting an attached protein structure, molecule, sequence alignment, genome track, or notebook in the chat on a computer opens an interactive viewer. HIPAA organizations and some Enterprise organizations, including those with the Compliance API turned on, get plain text instead. In those organizations plain text is the expected behavior.

**Viewers, comments, or the LaTeX editor don't appear.**
On Team and Enterprise plans all three depend on **Artifacts** being on. An Owner can check this under **Organization settings > Artifacts**.

**A teammate can't explore results in a chat I shared.**
On Team and Enterprise plans, people in your organization can explore figures, tables, protein structures, and other results from a shared chat in interactive viewers. They don't have to add the **Claude Science** plugin themselves, but this holds only as long as the organization makes the plugin available to them. Confirm that it does.

**My `.tex` file shows no PDF, or an old one.**
This entry applies on Enterprise plans and to any file that opens with an **Edit** button. Such a file shows its **Source**, and a **PDF** appears only if Claude compiled one. When the file was made in the cloud, **Make PDF** creates a missing PDF and **Recompile** refreshes an outdated one. When Claude made the file on your own compute and you edited it, **Done** saved the changes without compiling, so ask Claude for a new PDF.